Interactive work in Claude Code, such as rapid iteration or live debugging, is where speed can be worth paying more per token. Fast mode makes that trade, and it is off unless you enable it. To have it on in sessions where it's available, set the Boolean `fastMode` key to `true` in a user, project, local or managed settings file:

```json
{
  "fastMode": true
}
```

A value of `false`, or no value at all, keeps fast mode off. Fable 5.2 adds a condition: the saved value only works if you also ran `/fast` while using Fable 5.2.